**Telling what Claude has picked up, and which lines it will see**

Camille, a mobile developer, has her IDE connected to Claude Code. While Claude is busy, she highlights a function, types "simplify this" and presses `Enter`, then moves on to another file. She wonders whether Claude has started on her request, and whether "this" now points at the wrong code.

Claude Code's message queue, which holds messages sent while Claude is working, answers both questions. Sent and queued messages show in gray until Claude starts responding to them, so a gray message is one Claude hasn't begun yet.

The highlighted code is safe as well. A message queued with a selection attached from a connected IDE keeps the selection Camille had when she pressed `Enter`. She can select other code while she waits without changing what the queued message refers to.